Priya runs a support agent that connects to several MCP servers. Its context fills up sooner than the list of tools seems to explain, and she suspects the servers are adding text of their own.

The TypeScript Agent SDK can show her this. MCP servers can supply instructions, which are usage notes that Claude Code adds to context. Calling `getContextUsage()` on the Query object that `query()` returned gives a response with a `categories` list of per-category token totals. The `mcp_instructions` row in that list counts the tokens of those server instructions, and `mcp_tools` is a separate row identifier.

```typescript
const usage = await q.getContextUsage();
const row = usage.categories.find((c) => c.id === "mcp_instructions");
console.log(row?.tokens);
```

Finding the row by its `id` needs Agent SDK v0.3.304 or later.